**A Trial from Design to Close, as the clinical-trial-protocol Skill Describes It**

Anthropic's clinical-trial-protocol skill, published in the anthropics/healthcare repository, has Claude write preliminary protocols. Its Study Design instructions call for roughly 150 lines across 4.1 Overall Design, 4.2 Scientific Rationale for Study Design, 4.3 Justification for Dose and 4.4 End of Study Definition. Read together with the safeguards in Section 2.3, they trace a study's course.

**On paper.** Subsection 4.1 fixes the phase (Phase 2 or 3 for drugs, Pivotal for devices, or N/A), the choice between randomized and single-arm and between controlled and uncontrolled, the blinding level and who is blinded, the allocation ratio (1:1, for example) and any stratification factors. It describes the arms, the count and distribution of sites, and per-arm and total sample size. It also gives the lengths of enrollment, treatment, follow-up and the whole study.

**At entry.** Eligibility criteria reduce risk by selecting patients, and prior data guide dose selection. Participation is voluntary and rests on informed consent.

**During the study.** Risk minimization continues through frequent monitoring per the Schedule of Activities (SoA), trained staff, stopping rules and oversight by a data and safety monitoring board (DSMB). Participants keep withdrawal rights and confidentiality.

**When one participant finishes.** Under subsection 4.4, completion comes with the last visit or procedure in the SoA, final follow-up included.

**When the whole study finishes.** The global end is set at the last participant's last visit, at database lock or on a specific date.

**If it stops sooner.** Subsection 4.4 also states the circumstances for early termination, which include safety concerns, futility, external data, a regulatory decision or a sponsor decision.